The self-hosted runner for Claude Code had a breaking change in version 2.1.349 concerning agent names. Sessions without workspace trust now ignore a repository's agent when it is named like a built-in one, such as `Explore`. The agent's tool and turn limits are ignored along with it. The changelog's instruction for such an agent is to rename it.